Web tools, the `web_search` and `web_fetch` pair, matter when agents are moved from the hosted Claude Managed Agents service to a self-hosted server. They are off by default on a self-hosted server, so a moved agent keeps its web access only if the operator turns them on. From that point, what an agent can read follows its own web search and web fetch restrictions, the same way it does on the hosted service. Enabled tools can carry session text to the provider's search service and to the sites read.